The variance-commentary skill in Anthropic's anthropics/financial-services repository tells Claude where to find a variance driver, the one-sentence reason that a financial line moved. Claude is to look at the activity behind the line through the internal-gl MCP (Model Context Protocol) connection. The kinds of activity that the skill names are the journal-source breakdown, vendor mix, headcount delta and volume × rate.